Prompt frames are the payloads that Inference hooks send to a Claude Enterprise organization's AI security server for prompt checks. For an attachment, a prompt frame can hold metadata and extracted text. It never holds raw file bytes or raw image bytes. The text may also be incomplete, since the transcript might include only the parts of a document that Claude reads as text. A server making an allow or deny decision from a prompt frame works with this limited view of the file.